# Briefing for a developer reading the road trip planner code

**What it is.** `managed-agents/roadtrip-planner`, in the `anthropics/claude-quickstarts` GitHub repository, is Anthropic's Next.js demo of a chat running directly on a Claude Managed Agents session. Its agent plans road trips around any US national park, and one screen exercises four API features: `event_deltas` for streaming a turn live, `injection_location` for vault credentials, `agent_with_overrides` for per-session settings, and a `multiagent` coordinator that hands drafts to a second agent.

**Where state lives.** There is no database and no chat framework to look for. The message list is the session's event log, fetched as `GET /v1/sessions/{id}/events`, and the live tokens are the session's SSE (server-sent events) tail. The browser keeps the session id in one httpOnly cookie. In the streaming path, the server contributes only a thin proxy that keeps the API key away from the browser.

**Files to open.**

- `src/lib/use-managed-agent-session.ts` uses `accumulateManagedAgentsEvent`, an SDK helper, to fold streaming previews in the browser.
- `src/lib/transcript.ts` folds the event log into turns that can be rendered, and places thread events in the rail and the chat.
- `src/app/api/session/route.ts` creates each session with the `agent_with_overrides` selector. The model picker adds a `model` override, so one stored agent runs on a different model without per-user copies or new versions.
- `agents/setup.sh` holds two credential blocks. `NATIONAL_PARK_SERVICE_API_KEY` for `developer.nps.gov` is injected in the `X-Api-Key` header, and `WINDY_API_KEY` for `api.windy.com` is injected in the JSON body as `"key": ...`. The type and vault match, the `injection_location` values are opposite, and each is hardcoded to what its vendor documents. Neither value is ever visible to the model.